An agent for testing a desktop accounting program must click through screens, check a web portal, run scripts, edit config files and jot down progress. Its developer hopes Anthropic has ready-made definitions, and asks who would execute them.

The Claude API offers five Anthropic-schema tools for these operations: `computer` controls a desktop, `browser` controls a browser, `bash` runs shell commands, `text_editor` edits files, and `memory` manages scratchpad memory.

Anthropic publishes the schemas, but the tools are client-executed, exactly like user-defined tools that a developer writes from scratch. The response contains a `tool_use` block requesting an action, the testing application's code performs it, and the application sends back a `tool_result`. The developer still has to supply the code that clicks, types, runs and saves.